**We enabled prompt caching on our Claude Message Batches and a good share of the requests still miss the cache. Is that a bug? What hit rate is normal?**

Misses are expected. The Message Batches API provides prompt cache hits on a best-effort basis, since it processes a batch's requests asynchronously and concurrently. Marking content with `cache_control` therefore doesn't guarantee that every request reads it from the cache.

Typical hit rates span a wide range, from 30 percent to 98 percent, and where you land depends on your traffic patterns. To move toward the upper end, put identical `cache_control` blocks in all requests, share as much cached content across them as you can, and keep requests flowing steadily.